The "Tips for Creating Domain Files" in the data-context-extractor skill of Anthropic's Data Analyst plugin include two on scope. Domain files are reference documents for one area of data, such as revenue or users. The first tip says to start with the most-queried tables and not to try to document everything. The second says to include column-level detail only for important columns and to skip obvious ones like `created_at`.